An admin at a bike-share operator swapped the secret on one of Claude's Slack logins without using the company's scripts. The developer who keeps a table of those logins wants to update the right row and not create a duplicate.

The login is a credential in a Claude Tag Bundle. When its secret is replaced outside the Claude Tag API (beta, Claude Enterprise organizations only), the Activity Feed records `ccr_agent_proxy_credential_rotated`, provided the Compliance API is on. The event has two IDs: `previous_credential_id` is the credential's `id` before the change, and `credential_id` is its `id` after.

The developer finds the row by `previous_credential_id` and stores `credential_id` in it. Replacing a secret is one of the changes whose events differ between the API and claude.ai, and some replaced secrets lack the Bundle's `id` in `profile_id`.